A name mismatch and a malformed request are refused differently. If the TLS server name, the Host header or an absolute-form authority fails to name the target, or the server name is unreadable, the answer is 421 with `X-Deny-Reason: misdirected`. Status 400 with `bad_request` is for a request head beyond 2 MiB, an HTTP/1.1 request lacking Host, a malformed target, or any request the external decider process cannot be asked about. Both answers come from srt-proxy, the HTTP proxy that Anthropic ships in its Sandbox Runtime.